The `zoom-meeting-sdk-react-native` skill, part of the partner-built Zoom plugin in Anthropic's anthropics/knowledge-work-plugins repository, is marked `user-invocable: false` in its front matter, the metadata block at the top of its `SKILL.md` file. The same block lists six trigger phrases, all concerning Zoom meetings in React Native or the mobile wrapper:

```yaml
user-invocable: false
triggers:
  - react native meeting sdk
  - zoom react native
  - meetingsdk-react-native
  - join meeting in react native
  - start meeting with zak
  - zoom mobile sdk wrapper
```